On the first morning of a large conference, a floor manager is fielding questions by radio. Who has arrived, which room holds the next talk, and how many people fit in it? The spreadsheet she downloaded last night is already stale.

The RainFocus connector for Claude is built for these lookups. According to its Claude marketplace listing, it lets Claude look up attendees and speakers, query session schedules and room assignments, check session and room capacity, monitor on-site check-in status, and review exhibitor and booth records. The listing says that all of this comes live from the event, without CSV exports or manual API wiring, so she would not depend on an old file. Her organization needs a RainFocus account with Integration Suite access and a configured MCP Profile, the RainFocus layer that connects AI agents.